**My script pages through the Claude Code managed settings RBAC groups and sometimes dies with a 409 partway through. Should I just retry that page?**

No, start over from the first page. `GET /v1/organizations/claude_code/managed_settings/rbac_groups` returns RBAC Groups sorted from highest precedence down. When that order changes between one page request and the next, the request fails with `409`.

The fix is to list again from the beginning: drop the `page` parameter, discard the entries you had collected, and walk through the pages anew using each response's `next_page` token. Build this restart into your pagination loop for this endpoint of the Claude Code Managed Settings API, which is in beta and open to Claude Enterprise organizations only.